An instruction that matters on most turns of a shopping conversation is not left to load on demand. How results are presented, what the cart and checkout steps mean, and how answers stay grounded in tool results are rules of that frequent kind. A developer looking for them among the on-demand skills will not find them there. In the customer-facing shopping agent of the open-source Claude for commerce blueprint, their home is the system prompt.